**Measured adoption versus over-engineering: two approaches to AI agents compared**

In the final chapter of its guide "Building effective AI agents" (Chapter 04, "Looking forward: the future of building AI agents"), Anthropic contrasts a measured way of adopting agents with over-engineering.

| Question | Measured approach | Over-engineered approach |
|---|---|---|
| What sets the level of complexity? | Business value | The most sophisticated architecture the team can build |
| Where does work begin? | With single agents, used to prove ROI (return on investment) | With over-engineering "right out of the gate" |
| How do results compare, by Anthropic's claim? | Consistently outperforms | Consistently outperformed |

The measured approach has two further habits in Anthropic's description. Systems are built to be observable from the first day, and the architecture evolves in response to what the data reveals. Anthropic says that a team combining these habits with a single-agent start will see the best results.

Taking the measured route does not mean staying simple forever. The same chapter argues that the organization able to win is the one that can iterate rapidly between simple and complex approaches as its business requirements evolve. A team might run one agent on a focused task and adopt a more elaborate design when requirements change. The test that Anthropic applies throughout is whether technical complexity is aligned with business value, and sophistication pursued for its own sake does not meet it.